**Q: We push a huge stream of documents through Claude every day, all on `claude-opus-5-6` because it's the default. Is there a better fit for that volume?**

Yes: `claude-sonnet-5-6` is the suggested model for high-volume production workloads on the Claude API. It costs $2.00 per 1M input tokens and $10.00 per 1M output tokens, against $4.00 and $20.00 for `claude-opus-5-6`, so the same token counts cost half as much. In the Python SDK you change the model name:

```python
standard_response = client.messages.create(
    model="claude-sonnet-5-6",
    max_tokens=16000,
    messages=[{"role": "user", "content": "Summarize this document"}]
)
```

`claude-opus-5-6` remains the default for most tasks. Bulk traffic like yours is the case where Sonnet is preferred.